The Hugging Face Skills plugin, listed in the Claude plugin marketplace, includes 8 specialized skills. They are model training, dataset creation and management, model evaluation, compute job execution, experiment tracking with Trackio, research paper publishing, reusable tool building, and Hub operations via the HF CLI. The last of these works with the Hugging Face Hub through its command-line interface.